# Glossary: terms for calling the Claude Messages API over raw HTTP

**Raw HTTP.** Calling the Claude API with no client library, by sending a JSON body to `https://api.anthropic.com/v1/messages` with a tool such as cURL. It suits a developer who needs the bare requests, or whose language has no official Anthropic SDK.

**Server-Sent Events (SSE).** The format of a streamed Messages API reply. Each event takes two lines: an `event:` line with the event's name, and a `data:` line of JSON whose `type` field repeats that name.

```
event: message_stop
data: {"type":"message_stop"}
```

**Message-level event.** An event that concerns the reply as a whole. These sit on the outside of the stream: `message_start` comes first, and `message_delta` and then `message_stop` come last.

**Block-level event.** An event that concerns one content block, meaning one piece of the reply such as a run of text. These sit between the message-level events, in the order `content_block_start`, `content_block_delta`, `content_block_stop`.

**`message_start`.** The opening event. Its data wraps a `message` object that has an `id` of the form `msg_...` and `"type":"message"`:

```
event: message_start
data: {"type":"message_start","message":{"id":"msg_...","type":"message",...}}
```

The outer `type` names the event, and the inner `type` describes the wrapped object.

**`anthropic-version`.** The version header on a raw request, written in cURL as `-H "anthropic-version: 2026-10-21"`. It travels with the API key header and with `Content-Type: application/json`, which declares that the body is JSON.